A product lead has to pick one AI model for creative work and finds that general scores say little about how much fixing her team will do afterward. Sett, which builds playable ads for game studios, answered that with an internal metric it calls the "Last Mile": how much human work remains after the AI has completed its portion of a task. Sett ran comparative tests against other leading models and chose Claude, building on Opus 4.5 as its core model. Yoni Blumenfeld, Sett's CTO, said in Anthropic's case study: "Our 'Last Mile' metric confirmed that Claude's output required the least amount of refinement to reach a finished state." The finding is Sett's, from its own tests.